`GET /v1/organizations/ip_allowlist` reads an organization's IP allowlist through the Claude Admin API (beta). The response is an object of type `ip_allowlist` with `ip_ranges` (the ranges), `ip_ranges_version` (a string identifying this list) and `enforcement` (the allowlist's state). In the Python SDK:

```python
client = anthropic.Anthropic()

allowlist = client.beta.organization.ip_allowlist.retrieve()

print(f"ranges: {', '.join(allowlist.ip_ranges)}")
print(f"version: {allowlist.ip_ranges_version}")
```